**Which MCP server's instructions use the most tokens? (TypeScript Agent SDK)**

The `mcp_instructions` row in the `categories` of `getContextUsage()` gives one total for the usage notes from all connected MCP servers. A per-server breakdown comes as `{ serverName, tokens }` entries in the `mcpInstructions` field, available in the TypeScript Agent SDK from v0.3.304. The numbers are estimates whose sum equals that row's total, and the server names are the same ones `mcpServerStatus()` gives as `name`. When no server supplies instructions, you get an empty array.

```typescript
// q is the Query object that query() returned
const usage = await q.getContextUsage();
console.log(usage.mcpInstructions);
```